**Is there a checklist I can run my few-shot samples through before shipping a Claude prompt?**

Check three qualities, which apply to current Claude models (Claude 4.6 and later, Claude Haiku 4.5):

- **Relevant:** each sample closely mirrors your real use case.
- **Diverse:** the set covers edge cases and varies enough that Claude doesn't absorb patterns you never intended.
- **Structured:** every sample sits in an `<example>` tag, with multiple samples grouped under `<examples>`, so Claude can tell them apart from instructions.

For a ticket classifier, the structure looks like this (shortened to two items; 3–5 works best):

```xml
<examples>
  <example>Ticket: "I was charged twice." Label: billing</example>
  <example>Ticket: "App closes when I open settings." Label: bug</example>
</examples>
```